Kenji, a data engineer, has been asked to load public web-research test questions into a Claude evaluation, and he needs to know which sets to get and what shape the rows must have.

The agentic search harness in the Claude Cookbook notebook published on June 25, 2026 targets two benchmarks on the Messages API. BrowseComp has 1,266 questions and comes from Wei et al., 2025 (OpenAI). DeepSearchQA has 900 questions and is available on Kaggle Benchmarks.

The harness expects every row to carry three fields: `problem`, `answer`, and `answer_type`. Kenji maps each dataset's own schema onto those names when he loads it. For reference, the notebook's demo questions use answer types such as "Single Answer" and "Set Answer". Those three demo questions were written for the notebook and are not drawn from the 900 DeepSearchQA questions.